**What does a correct reply to Claude's `new_tab` call look like, and which URL do I report if the tab redirects?**

In the Claude API's browser use tool (`browser_toolset_20260801`), `new_tab` arrives with empty `input`. Open the tab, make it active, and return a `browser_state` block with the full tab inventory and exactly one `tab_opened` state change whose `tab_id` matches the active entry:

```json
{
  "type": "tool_result",
  "tool_use_id": "toolu_01WvHSbQVV9j5nWGvTmk4vNL",
  "toolset_name": "browser",
  "content": [
    {
      "type": "browser_state",
      "tabs": [
        { "tab_id": "tab-1", "title": "Documentation", "url": "https://example.com/docs" },
        { "tab_id": "tab-3", "title": "", "url": "about:blank", "active": true }
      ],
      "state_changes": [{ "type": "tab_opened", "tab_id": "tab-3" }]
    }
  ]
}
```

Report the URL the tab was opened at, here `about:blank`, and not a later redirect target. Subsequent results carry the tab's URL as it stands at that point.